**Q: Our gateway talks to the Claude API with a plain HTTP library, and its requests never show up under our OpenTelemetry traces. What ties a request to a trace?**

The `traceparent` request header does. When a Claude API request goes out without the Anthropic SDK, over raw HTTP or through some other client, you add that header yourself. It carries the trace context of the active span, meaning the span that is current when the request is built. In Python, OpenTelemetry's propagator writes it into your headers dict:

```python
from opentelemetry.trace.propagation.tracecontext import TraceContextTextMapPropagator

TraceContextTextMapPropagator().inject(headers)
```

Here `headers` is the dict you already send with the request. After the call it also holds `traceparent` for the active span, so run `inject` while your own span is active and then send the request with that dict.